`directory`, `provides` and `advice` are top-level fields in the report from Claude Code's `claude plugin validate --json`. `directory` (v2.1.305 or later) has the results of the checks against Anthropic's directory, or `null` when there was no plugin to check and `--profile directory` wasn't passed. `provides` (v2.1.326 or later) lists the plugin's components by kind, or is `null` when the run can't list them. `advice` (v2.1.295 or later) holds entries with `file`, `message` and `installLine`, meaning the README, the advice text and the line to paste.